Omar is writing response types for an MCP client library. He copied his catalog type for the single-package lookup, and it now has a field for fetching the next page. He also wants to know whether to expect hints about how long to cache the answer.

For the first question, the MCP Skills Extension (SEP-2640, created 2026-04-23) is definite. A `skills/get` result, which holds the entry for one Agent Skill, carries no pagination cursor, because a single entry is not a list. Omar can remove that field.

The second question has no settled answer in the SEP. It leaves open whether the result should also carry `ttlMs` and `cacheScope`, the base protocol's caching attributes from SEP-2549, as `resources/read` results do. Since SEP-2640 is a Final, historical record of the accepted design, the current MCP specification and its changelog hold the authoritative requirements.